**An override that does nothing**

Sunita switched off her team's ticketing integration in Claude Code weeks ago. Wanting it back, she hand-edits `~/.claude.json` and adds the server's name to `enabledMcpServers`, expecting "enabled" to beat "disabled". The server stays off.

Claude Code consults exactly one of two lists for each Model Context Protocol (MCP) server, so neither list overrides the other. `disabledMcpServers` is the opt-out list for regular servers, such as ones a user configured. `enabledMcpServers` is the opt-in list for built-in servers that default to off, such as `computer-use`. Claude Code ignores a regular server added to `enabledMcpServers`, and it equally ignores a default-off built-in server added to `disabledMcpServers`.

Sunita's ticketing server is a regular one, so only `disabledMcpServers` counts. She can toggle it back on in the `/mcp` panel.